# Decision Guide: Which Pattern Does a Claude Code Plugin Command Need?

These questions sort among patterns in the command-development reference of the plugin-dev plugin (`plugin-features-reference.md` in anthropics/claude-plugins-official). Throughout, `${CLAUDE_PLUGIN_ROOT}` is the variable that resolves to the plugin directory's absolute path, `$1` is the command's first argument, and `` !`...` `` runs bash.

**Does the command accept input?** The reference says to validate it before processing. The approaches it names are bash validation with grep or test, inline validation in the prompt, and validation by a script.

**Does it depend on files shipped in the plugin?** Use plugin resource validation. The example declares `allowed-tools: Bash(test:*)` and applies `test -f` to `${CLAUDE_PLUGIN_ROOT}/config.json`, `test -d` to `${CLAUDE_PLUGIN_ROOT}/scripts` and `test -x` to `${CLAUDE_PLUGIN_ROOT}/bin/analyze`. Analysis goes ahead only when every check passes. Otherwise the command reports which components are missing and the steps to install them.

**Can a script fail while running?** Use graceful error handling:

```markdown
Try processing: !`node ${CLAUDE_PLUGIN_ROOT}/scripts/process.js $1 2>&1 || echo "ERROR: $?"`
```

After a success, the command reports results and suggests next steps. After a failure, it explains likely causes, provides troubleshooting steps and suggests alternative approaches.

**Is it a complex workflow that uses several plugin capabilities?** That is the case for a multi-component plugin command, which coordinates multiple components, such as a script, an agent, a skill and a template, from one command.

**What should happen on a bad path?** Whichever pattern is chosen, the reference's best practices expect commands to handle edge cases, listing missing files, invalid arguments, failed script execution and missing dependencies. An error message should cover three things: what went wrong, how to fix it, and what alternatives exist.